An assistive technology specialist opens a math check's HTML to see whether its drawings will be spoken aloud for a blind student.

In the `k12-check-for-understanding` skill from Anthropic's anthropics/k12-teacher-skills repository, each SVG figure uses `role="img"` with `aria-labelledby` pointing to both its `<title>` and its `<desc>`, which makes a screen reader announce them. The skill's template wires it this way:

```html
<svg viewBox="0 0 420 110" role="img" aria-labelledby="i1-t i1-d"
     xmlns="http://www.w3.org/2000/svg">
  <title id="i1-t">[what the figure shows, in the terms the item is read in]</title>
  <desc id="i1-d">[enough detail to work the item from this text alone]</desc>
</svg>
```

Identical markup goes in both files of the check, the student handout and the teacher guide. Where the answer depends on a property that only the figure carries, the item stem (the question's prompt) names that property too.